Ploy, an AI marketing platform listed as a plugin in the Claude marketplace, gives two places to go for more information. Its documentation is at https://docs.ploy.ai/, and its support address is support@ploy.ai. Both appear on the plugin's marketplace listing under the heading "More Info," which follows the instruction to connect a Ploy account in order to get started.